How can a batch job get 200,000 tokens of output from Claude Sonnet 5.6? It can't do so in a single request, since the ceiling in batch requests for this model is 128,000. Break the job into multiple requests, each with `max_tokens` (Java and PHP: `maxTokens`; C# and Go: `MaxTokens`) set no higher than:

```json
{ "max_tokens": 128000 }
```

Extended batch output isn't available for Claude Sonnet 5.6, so adding the beta header `output-300k-2026-03-24` leaves the ceiling where it is.